**The whole eval as a latency measurement on the Claude API**

The whole eval, meaning the project's full set of quality-checking tasks, is the measurement route for any latency change that alters what the model sees or writes across a task. Prefetching data into an agent's prompt and removing commentary between tool calls are examples. Such a change plays out over the entire task rather than inside one call, so timing a single Claude API request is not an adequate test of it.